**Q: Our Team organization has zero data retention. As the owner, how do I enable the merged chat and Cowork experience?**

You can't at present. The new unified Claude experience isn't available yet to organizations with zero data retention (ZDR), and owners of those organizations can't turn on the Chat and Cowork unified setting. Your members keep using the separate chat and Cowork as they do today. The rollout dates for other Team organizations don't apply to you either: neither the default-on date of December 1, 2026 nor the end of the separate chat and Cowork experience on February 1, 2027 covers ZDR organizations.